The MCP authorization flow, defined for HTTP-based transports in the Model Context Protocol specification version 2026-07-28, opens with an MCP request that carries no token. The MCP server replies with HTTP 401 Unauthorized and a `WWW-Authenticate` header. From that header the client extracts the `resource_metadata` URL and requests the Protected Resource Metadata from the MCP server. It parses the returned metadata, extracts the authorization server or servers, and determines which one to use.